**Announce, write inline, or flag: three treatments in one crm-autopilot run**

The log-call example for crm-autopilot, a skill in Anthropic's small-business plugin, records a meeting in HubSpot after the user says "Log this call." Three pieces of that work involve the user in three different ways.

*Announced before writing: a new contact.* Every external attendee is looked up in HubSpot using their email address. When a lookup finds no one, the example has Claude state that it is creating the contact before the write happens. The record is built from `email`, `firstname`, `lastname` and `company`. The company name is inferred from the domain of the email address, as when the fictional `ben.rivera@acme.com` yields `company: Acme`. The new contact is then associated to the deal.

*Written inline: the call activity.* The HubSpot record of the call itself is what the user explicitly requested. The example's approval gate, the step that accounts for how each write was cleared with the user, notes that this activity is written inline on the strength of the "log this call" request, while contact creation was announced in advance.

*Written and flagged: missing notes.* A calendar event without a description gives the skill no meeting notes to record. The property `hs_call_body` is filled with "Meeting held; notes to be added." and the user is told that this wording is a placeholder. The example's notice reads: "Call body is a placeholder — add your notes if you want them on the deal timeline."